**Back online with a paused session: what to answer, what to skip**

Your worker dropped its connection, and the Claude Managed Agents session it served is paused on custom tool calls. To resume, find the calls awaiting an answer, then discard any that belong to a terminated thread or that hold a result from someone other than you. The candidates are listed in `stop_reason.event_ids` on the latest `session.status_idle` event. If the agent uses async tools, don't treat that list as exhaustive: it might not include a call that is waiting.